The `speed` parameter with the value `"fast"` is conditional on platform support for Claude Opus 5.6 and Claude Sonnet 5.6. Unless the Fast Mode page lists it for the platform that receives the request, either model returns HTTP 400. A 400 is an `invalid_request_error` and is not retryable, so the field has to come out of the request on a platform where it isn't listed.

```json
{"speed": "fast"}
```